Someone who wants to call Anthropic about a Claude or Console account problem will find no support line to dial, and there is no video or live chat option either. Help arrives in writing instead, in the support messenger and by email. An Enterprise customer whose problem calls for working through it live with Anthropic should ask their Anthropic account team, which is the route for setting up a live working session.